Each Monday a script at a toy manufacturer emails department heads a table of Claude Enterprise project usage. The design department protests that its busiest projects, all created in the new projects experience, never show up. The script calls one endpoint, the classic project usage endpoint of the Claude Enterprise Analytics API.

That endpoint reports classic projects only. From November 30, 2026, the Analytics API reported daily usage of the new projects experience, which was in beta for Claude Enterprise organizations, at a separate address:

```
GET /v1/organizations/analytics/projects
```

The fix is a second call. The script keeps the classic endpoint for classic projects and adds the request above for the design department's projects. An organization that uses both kinds of project needs both endpoints to see all of them.